**Q: I've got two snapshots of a Telnyx assistant's setup. Will assistant-diff tell me which version handles conversations better?**

No. The `assistant-diff` skill, part of the Telnyx AI plugin in the Claude marketplace, is meant for configuration review, and its description rules out using it to judge conversation performance. It takes two synthetic configuration snapshots of a Telnyx AI assistant and compares them for changes in three places: the model, the tags and the webhook timeout. The comparison can show that one of those settings differs between the snapshots, while the question of which setup performs better in conversation falls outside the skill's stated use.